**`content-strategy`, `canva-creator` and `social-content-engine`**

These three skills handle content in the Claude Small Business plugin (Pro, Max, Ultra, Team and Enterprise plans). `content-strategy` reads sales data, finds what's selling and what isn't, and drafts a content plan that pushes the winners. `canva-creator` builds a campaign from an approved brief, including a posting calendar, social designs, captions and email copy, using Canva, HubSpot, Shopify and Square by default. `social-content-engine` keeps the social calendar full with on-brand posts ready for approval. Generating designs may need a higher tier in the connected tool.